**Q: I'm new to AI code review. If I have Claude review our pull requests, what should I actually ask it to look for?**

Anthropic's "The AI-native SDLC playbook" (Louis Claxton, August 21, 2026) answers this with a sample REVIEW.md, the review policy file that a tech lead writes at the repo root. The sample tells the reviewer to make three passes over each PR and to tag every finding with the pass that produced it:

```markdown
## Passes
Run three passes and tag each finding with its pass:
- Bugs: logic errors, broken edge cases, subtle regressions
- Security: injection risks, authentication gaps, PII in logs
- Compliance: the change matches spec.md, plan.md and our design principles
```

In the Compliance pass, spec.md is the requirements spec and plan.md is the implementation plan, so that pass checks the change against what the team agreed to build.